**Q: I'm exporting Anthropic TypeScript SDK spans over OTLP. Importing `@opentelemetry/exporter-trace-otlp-http` fails with "Named export 'SeverityNumber' not found". What broke?**

This is a version conflict between OpenTelemetry packages. Starting at version 0.300.0, the exporter requires a newer `@opentelemetry/api` than `@opentelemetry/sdk-trace-node` permits. You have two ways out.

To stay on `@opentelemetry/sdk-trace-node`, install an earlier exporter:

```bash
npm install @opentelemetry/exporter-trace-otlp-http@"<0.300"
```

To use the latest exporter, remove `@opentelemetry/sdk-trace-node` and install these packages in its place:

```bash
npm install @opentelemetry/api @opentelemetry/sdk-trace @opentelemetry/context-async-hooks @opentelemetry/core
```

With the second option, also set up and register your tracer provider, the object that creates spans and passes them to the exporter, before the first Anthropic SDK call you want to trace.